**Mock data in the Claude Agent SDK workshop**

Local mock data backs every tool in `anthropics/agent-sdk-workshop`, the workshop for the Python Claude Agent SDK. The data is static JSON kept in the repository, so the tools call no external APIs and need no third-party keys. The Claude API itself is the only network dependency. For production use, the mock implementations would be swapped for real integrations, and the `@tool` contract, the decorator-based way the tools are defined, stays the same.